**`cache_control` breakpoints in resent history**

`cache_control` breakpoints on earlier turns don't go out a second time from the SDK thread helper for Claude's message threads (beta). Whenever the helper resends those turns, as in a replay (a new create request with the full conversation) or the first turn of a fork, it leaves their breakpoints out. Four things are sent exactly as given: the newest messages, `system`, `tools`, and the top-level `cache_control`.